**Q: Bubble already had a tool that generated complete apps from a prompt. Why build a separate agent on top of that?**

A: One pass wasn't enough. Bubble's Claude-powered AI app generator could create a full working app from a prompt, but users still needed to iterate on what it produced in order to move past prototypes into real products. For that reason the team built the Bubble AI Agent, a Claude-powered assistant that helps users refine and extend their apps from within the Bubble editor. Bubble's Claude case study presents the two as a sequence: the generator produces the initial app, and the agent supports the changes that follow.